The Adobe for creativity connector, according to Adobe, lets anyone start concepts in Claude and then take social posts, presentations, flyers and more "from draft to done in Adobe Express." Adobe also says marketers can turn an idea from Claude Design, Anthropic's product for building visuals with Claude, into a personalized, on-brand website or email campaign using Adobe Experience Manager and Adobe Journey Optimizer.